**First week on Google Cloud. People tell me to "ask the metadata server" for a token to federate to the Claude API. What does that request look like?**

The metadata server is an endpoint reachable from inside your Google Cloud workload at `http://metadata.google.internal`. On demand, it returns a Google-signed identity token for the service account attached to the workload. For Workload Identity Federation (WIF) to the Claude API, send this:

```text
GET http://metadata.google.internal/computeMetadata/v1/instance/service-accounts/default/identity?audience=https://api.anthropic.com&format=full
Metadata-Flavor: Google
```

Three parts deserve attention. The `Metadata-Flavor: Google` header accompanies the `GET`. The `audience` parameter holds the value you register on the Anthropic side. And `format=full` makes the token carry the `email` claim. Your workload then exchanges the returned token for a short-lived Claude API access token.